Years of session notes go into each progress report that a speech-therapy records product drafts, and the developer has been chopping them into small pieces. She also wants tool activity streamed in finer detail. Her Claude API organization has HIPAA readiness, the arrangement for handling protected health information, and she assumed that both improvements would fall outside it.

Both stay inside. The 1M token context window is HIPAA eligible, and so is fine-grained tool streaming. Each is used on the `/v1/messages` endpoint, and each is also eligible for zero data retention, in both the Legacy ZDR form and the beta Enterprise Frontier Safeguards (EFS) ZDR form.

That eligibility belongs to these two features only. If the same request adds another Messages API feature, such as `code_execution` or `thread`, that feature carries its own rating, and those two are marked "No" for ZDR and HIPAA.